Can the user answer without scrolling? That test decides how much Claude should ask in a single turn while setting up Anthropic's `regulatory-legal` plugin. The limit is 2-3 answerable prompts, and each subpart is tallied separately, which makes a question with 5 subparts equal to 5 questions. Structured tap-through questions are favored wherever they fit, since they spare the user both typing and scrolling. This batch-size rule belongs to the plugin's cold-start-interview skill in the `claude-for-legal` repository.